Skills missing from a plugin loaded through the Claude Agent SDK call for a look at the folder structure. Under the plugin's `skills/` directory, every skill gets a separate subdirectory, so a skill named `my-skill` lives in `skills/my-skill/`. Inside that subdirectory there must be a file called `SKILL.md`, giving the full path `skills/my-skill/SKILL.md` relative to the plugin root.